The policy-monitor skill in the privacy-legal plugin of Anthropic's claude-for-legal repository tells Claude to ask the user when the regulatory footprint is ambiguous. If `## Regulatory footprint` says "GDPR / CCPA" but the scanned outputs surface PHI (protected health information), NPI (nonpublic personal information) or student data, Claude is to raise the mismatch before proceeding, with this wording: "Your footprint doesn't list [GLBA / HIPAA / FERPA / COPPA] but this sweep is looking at outputs that involve [category]. Should this regime be added to the footprint, and is there a sectoral notice to diff against?"